# Pairing session: who does what in a batch query

*Two developers are wiring a sales database to `claude-opus-5-6` through programmatic tool calling on the Claude API, where Claude's code calls tools from a code execution container (tool version `code_execution_20260120` or later).*

**Ines:** Do we write the loop over regions ourselves?

**Tom:** No, Claude writes that. We define the tool with a `name`, a `description`, an `input_schema` and `"allowed_callers": ["code_execution_20260120"]`. Ours is `query_database`, described as "Execute a SQL query against the sales database. Returns a list of rows as JSON objects."

**Ines:** So the description gives the output format. What would the script look like?

**Tom:** Typically like this:

```python
regions = ["West", "East", "Central", "North", "South"]
results = {}
for region in regions:
    rows = json.loads(await query_database({"sql": f"<sql for {region}>"}))
    results[region] = sum(row["revenue"] for row in rows)

top_region = max(results.items(), key=lambda item: item[1])
print(f"Top region: {top_region[0]} with ${top_region[1]:,} in revenue")
```

It totals revenue per region in a dict, picks the largest and prints just that one.

**Ines:** Then what is left for our client?

**Tom:** A loop of its own. After every response we read `stop_reason` and each `tool_use` block's `caller`. When the stop reason is `"tool_use"` and a caller names a code execution version, the script is paused on us.

**Ines:** And if several calls are pending?

**Tom:** They all get answered in one user message, with a `tool_result` for each. Then we check again.

**Ines:** Can I assume every call comes from code?

**Tom:** No. `allowed_callers` is strong guidance, not a hard block or a security boundary, so we also handle a direct `tool_use`.